Australians at risk of online harms have a government regulator whose job is to help safeguard them and to encourage online experiences that are safer and more positive. That body belongs to the Australian Government and acts as an independent regulator. Claude users in Australia will find it named in the Claude Help Center as the eSafety Commissioner.